**Q: I wrapped my short prompt in XML tags and Claude's answer barely changed. Did I do it wrong?**

Probably not. With simple prompts, XML tags might not produce dramatic improvements. The tags are delimiters, markers that show Claude where each part of a prompt starts and ends, and a simple prompt has few parts to separate. Their value is greatest when a prompt carries large amounts of context or data, mixes several distinct types of content, needs obvious boundaries between sections, or inserts text that could be mistaken for your instructions. If your prompt later grows to include code plus documentation, for example, wrapping them in `<my_code>` and `<docs>` tags helps Claude tell the two apart.